**Our IAM roles sit in a shared tooling account. Can my CI user attach one of those to a Claude agent for scheduled runs, and what permission does CI need?**

A role from a different account won't work. On Claude Platform on AWS, the role you set in an agent's `execution_identity`, which scheduled deployment runs use to create their sessions, must be in the same AWS account.

As for CI, the IAM principal that sets the role on the agent needs `iam:PassRole` on that role. No managed policy grants `iam:PassRole`, so you have to grant it to your CI principal yourself. Scheduled deployments are a beta feature of Claude Managed Agents.